When a teacher will project a graphic, Claude puts it on a separate canvas page titled "Teacher figures". Added printed material, whether tiers, a translation or one more printable, stays within the lesson's existing Design canvas, where it gets a page to itself laid out as a further series of artboards (one artboard per sheet of paper). This arrangement is specified in `claude-artifact.md`, the rendering guide for Anthropic's `k12-lesson-plan-creation` skill.